**jdtls-lsp: supported file extension**

The jdtls-lsp plugin for Claude Code lists one supported file extension, `.java`. Anthropic keeps the plugin in its `claude-plugins-official` GitHub repository, where it serves as the Java language server plugin, built on Eclipse JDT.LS. Files that end in `.java` are therefore the ones for which jdtls-lsp provides its code intelligence and refactoring.